"Send me the link and I'll sign it," writes the admin of a knitting-pattern translation platform, which calls the Claude API and plans a no-retention tier for yarn brands.

The agreement is the **Platform Zero Data Retention terms**, accepted under **Programs** in the Verification Portal by an admin of the organization that creates the platform's user profiles. The way into the portal depends on where that organization is. For the Claude API, the admin signs in at https://portal.anthropic.com/programs/platform-terms and selects the organization.

Amazon Bedrock is the exception: a company that uses it starts in AWS instead of at that address.

The developer's reply should carry a caution along with the link. Accepting too early can give zero data retention (ZDR) to customers who aren't eligible, so the team needs to read up on separating eligible traffic beforehand.